**Q: How do I create and manage spend limits for my organization through the Claude API? I'm just getting started with the admin side.**

Four operations in the Claude API beta reference handle the basics, spread across two paths:

```
POST   /v1/organizations/spend_limits
GET    /v1/organizations/spend_limits
GET    /v1/organizations/spend_limits/{spend_limit_id}
DELETE /v1/organizations/spend_limits/{spend_limit_id}
```

A POST to `/v1/organizations/spend_limits` sets a spend limit (Set Spend Limit), and a GET on that same path lists the organization's spend limits (List Spend Limits). To work with one specific limit, put its ID in place of `{spend_limit_id}`. Sending GET to that path retrieves the limit (Get Spend Limit), and sending DELETE removes it (Delete Spend Limit).